**When a workspace's `enabled` value can't settle a removal**

Seeing Claude off in a Slack workspace's `enabled` setting doesn't establish that Claude will stay off in every channel removed from Claude Tag. For one kind of channel, an administrator who needs Claude off should skip the removal and limit Claude in the channel while keeping it. That kind is a channel shared across an Enterprise Grid, and the rule applies to Claude Enterprise organizations removing channels with the beta Claude Tag API.